**Resuming a session without getting a silent copy**

Before version 2.1.257, resuming a Claude Code session with the `--bg` flag started a copy of it without saying so. The release changed two things: a session that nothing is running now carries on under its original ID, and any copy that does get started is announced to the user. The command affected is `claude --resume <session-id> --bg`.